A compliance analyst pasted in a regulator's notice, ran database searches and approved one web search. Reading the finished analysis, he needs to tell which citation came from where.

In Anthropic's claude-for-legal repository, the privacy-legal plugin's reg-gap-analysis skill tags every citation by origin, and citations that did not come from model knowledge keep their own tags:

- Tool-retrieved citations keep their source tag: `[Westlaw]`, `[issuing authority site]`, or the name of the MCP tool, meaning the research connector that returned them.
- Web-search citations remain `[web search — verify]`.
- User-supplied citations remain `[user provided]`.

Citations that he supplied with the notice therefore show as `[user provided]`, and the web results stay marked for checking. The three tiers `[settled]`, `[verify]` and `[verify-pinpoint]` are reserved for model-knowledge citations. The skill says never to strip or collapse any of these tags.